Claude for Desktop is the desktop application that Claude for Education users can install on macOS or Windows. The Mac version requires macOS 11 (Big Sur) or higher, and the Windows version requires Windows 10 or higher. To install it, a user visits the Claude downloads page and follows the installation instructions. Afterward, the app launches from the Applications folder on a Mac or from the Start menu on Windows.